**Should I replace the whole `egress` section of `cma-values.yaml` when switching to gateway mode? Self-hosted Claude Managed Agents, Kubernetes.**

Edit it in place and keep the other `egress` values. Change `egress.mode` to `gateway`, then add a `gateway` block under `egress`:

```yaml
egress:
  mode: gateway
  gateway:
    serviceIP: 34.118.224.53   # the address that you chose
    serverService: cma-server
    serverEgressService: cma-server-egress
    apiServerCIDRs:
      - 203.0.113.10/32        # the cluster's API endpoint
```

`serviceIP` is the free IPv4 address in the cluster's Service range that you chose for the egress gateway when you turned on the server's side. `serverService` and `serverEgressService` take the names of the server's two Services, which `kubectl -n cma-server get svc` lists. A new install names them `cma-server` and `cma-server-egress`, but use whatever the command prints for your cluster.